**If the service account is stolen**

During a tabletop exercise, a security consultant assumes an attacker has taken over the account that manages agent policies on the sandbox machine. What is left standing?

The openshell-policy threat model in anthropics/claude-quickstarts (Claude Managed Agents tools in NVIDIA OpenShell sandboxes) says one thing survives. A compromised agentpolicy account cannot widen a ceiling, the signed file giving the most access a kind of agent may hold. With `protect_signers` it can neither sign nor replace the signers file.

It can do everything else. It holds the gateway certificate, so it can approve any rule on any sandbox until that sandbox's next `verify-sandbox`, the proof of the policy that the gateway reports. It also writes the ledger, the environment map and `policy.yaml`. The surviving guarantee is stated with `protect_signers` in place.